A winning ad can be reworked in three ways on the Runway Creative platform: new hooks, new formats and new languages. Runway states in its Claude Marketplace listing that these variations are produced for every channel, as a way to scale what works. The agent that produces them from the original ad is powered by Claude and named Runway Agent.